`environment_archived` is an error code of the Claude platform's beta Environments API, returned with HTTP status 400. It means the environment is archived, and for that reason it cannot be updated. The error's `details` field has the type `BetaEnvironmentArchivedErrorDetails`, which holds the same code.

```
error_code: "environment_archived"
```